**Design Note: Adopting Claude Through Microsoft Foundry**

**Context.** Our company is an Azure customer, and our engineering group wants to add Claude to an internal project. Claude is offered in Microsoft Foundry in public preview, and this note records why we propose that route.

**Deployment.** We will deploy Claude by means of the APIs, tools, and workflows that Foundry provides. This lets our developers start building immediately.

**Procurement.** No separate vendor approval is required. The reason is that Claude in Microsoft Foundry works with the Azure agreements and billing arrangement we have today, so the project does not wait on onboarding another supplier.

**Finance.** We hold a Microsoft Azure Consumption Commitment (MACC), and Claude in Foundry is eligible for it. The finance team should record this eligibility when it reviews the proposal.

**Support.** If an engineer needs help while using Claude through Foundry, the first action is to review the support and help options for Azure AI services. The on-call runbook will point there.

**Risk to record.** The offering is at the public preview stage. Reviewers should approve the plan with that status in mind.

**Decision requested.** Approve deploying Claude through Microsoft Foundry under our existing Azure agreements, with engineering responsible for deployment, finance responsible for the MACC review, and the on-call lead responsible for the runbook entry.